A podcast producer records panel discussions over Zoom and wants a running text of the conversation. His developer, Kwame, asks which function hands over the combined sound of the meeting so that it can be passed on to a speech-to-text service.

In the Linux transcription bot guide of the Zoom plugin (partner-built/zoom-plugin in anthropics/knowledge-work-plugins), that function is the callback `onMixedAudioRawDataReceived(AudioRawData* data)`. It belongs to the bot's audio delegate, a class derived from the Zoom Meeting SDK interface `IZoomSDKAudioRawDataDelegate`, and it receives the meeting's mixed audio. The example reads the buffer and its properties from `data` and forwards them to the transcription client in one call.

```cpp
void onMixedAudioRawDataReceived(AudioRawData* data) override {
    uint32_t sample_rate = data->GetSampleRate();
    uint32_t channels = data->GetChannelNum();
    uint32_t buffer_len = data->GetBufferLen();
    char* buffer = data->GetBuffer();

    transcription_client.send_audio(buffer, buffer_len, sample_rate, channels);
}
```

The argument order is buffer, length, sample rate, channel count.